**Q: My Claude workflow calls five tools in sequence and it's slow and token-hungry. Can the model call them from code instead?**

Yes, the feature is called programmatic tool calling. It lets Claude call tools from within code execution, the sandbox where Claude runs code, and its purpose is to reduce latency and token usage in multi-tool workflows like yours. Anthropic launched programmatic tool calling in beta on November 24, 2025. On February 17, 2026, it was available on the Claude API with no beta header required, and the code execution tool dropped its own beta header requirement the same day.